A research manager at a publishing house planned to move his editors into projects where Claude does the coordinating. The editors say they cannot work in those projects, though they could last month. He wants evidence of what changed before raising it with the admins.

The Compliance API provides it. Calling `GET /v1/compliance/activities` returns `ClaudeOrganizationSettingsUpdated` activities, and each one lists the changed settings in `updates`. The entry to look for has the type `coordinated_projects_enabled`, which tracks the organization's "Project coordinator" setting. That setting governs whether members may work in projects that Claude coordinates, meaning projects whose `is_coordinated` is true.

```json
{
  "type": "coordinated_projects_enabled",
  "previous_value": true,
  "current_value": false
}
```

An entry with these values would show the permission being withdrawn. Either value is optional and can also be null.